**What Zoom REST API Developers Ask Most Often**

The Zoom plugin is a partner-built Claude plugin for planning, building and debugging Zoom integrations, published in Anthropic's knowledge-work-plugins GitHub repository. Its rest-api skill contains a troubleshooting file titled "Forum-Derived Top Questions (REST API)", which serves as a checklist of the questions that come up most often on forums about Zoom REST API integrations.

The checklist opens with fast routing questions, meant to be asked before anything else. Three of them establish what kind of integration is involved. The first concerns app type: Server-to-Server OAuth or User OAuth (authorization_code / PKCE). The second concerns the target endpoints, which may be meetings, webinars, recordings, users, reports or team chat. The third asks who the integration is acting as, meaning account-level automation or per-user actions.

After routing, the checklist groups recurring questions by topic. One group covers migration. The Zoom Marketplace JWT app type is deprecated for the REST API, and developers ask "How do I switch from JWT app type to S2S OAuth?" (S2S being short for Server-to-Server) and what `grant_type=account_credentials` and `account_id` are.

Webhooks form another group. Developers ask about verification, either CRC or event verification; they ask "which event proves the user actually joined?"; and they want to know how to limit events to subsets of users.

Recordings and transcripts make up a further group. The common asks there are downloading recordings, which involves `download_url` authentication and redirects, downloading in bulk across an account or across users, and getting transcripts along with knowing when transcription is available.